To keep track of conditions now and conditions on the way, wherever a person happens to be, Claude users can turn to features that include live radar, MinuteCast®, RealFeel® and RealFeel Shade™ Temperature. All four belong to the AccuWeather® plugin for Claude, according to its listing in the Claude marketplace.